**Q: My understanding is that the Anthropic Console's prompt improver adds step-by-step thinking to the instructions but leaves my examples alone. Is that how it works?**

Only the first half is right. In Anthropic's October 14, 2024 description, the prompt improver brings chain-of-thought reasoning, meaning working through a problem before answering, into two places. Its chain-of-thought reasoning method adds a dedicated section to the prompt for Claude to think through problems systematically before responding, which is meant to improve accuracy and reliability. A separate method, example enrichment, changes the examples: it augments the ones you already have with chain-of-thought reasoning that aligns with the newly structured prompt. Expect your examples to come back altered to match the new prompt.